Reveal Tunnel Token in the Claude Admin API uses the `POST` method at `/v1/organizations/tunnels/{tunnel_id}/reveal_token`, even though its job is to return a value, namely an MCP tunnel's current connection token. It is exposed as `POST` so that the token does not appear in intermediary access logs. The endpoint is deprecated, superseded by `/v1/tunnels` on the Claude API, and will be removed after a migration window.